**Q: Hitting the domain limit is a conflict with the Bundle's current state, so `domain_limit_exceeded` comes back as 409, right?**

It comes back as `400`. When you change a Bundle's domain entries through the Claude Tag API, which is in beta and limited to Claude Enterprise organizations, only one domain error uses `409`:

| Code | Status |
|---|---|
| `domain_already_exists` | `409` |
| `domain_read_only` | `400` |
| `domain_limit_exceeded` | `400` |
| `credential_host_restricted` on a domain entry | `400` |

Three different causes share `400`, so the status alone won't tell you whether the entry is read-only, the Bundle is full, or the organization blocks the host. Read `error.details.error_code` to tell them apart.